A null helper pointer in a Zoom Video SDK app on Windows can come from two lines in the wrong order. If the app asks for a helper while the SDK is not initialized, the getter gives back `nullptr`. The Zoom plugin's singleton hierarchy guide, in Anthropic's knowledge-work-plugins repository, shows the mistake below and corrects it by moving `sdk->initialize(params)` ahead of `sdk->getVideoHelper()`.

```cpp
// WRONG - SDK not initialized
IZoomVideoSDKVideoHelper* helper = sdk->getVideoHelper();  // nullptr!
sdk->initialize(params);
```